Recovering from a customer's key or bucket failure under Enterprise Frontier Safeguards (EFS) follows the same process as any other failed key or failed bucket. Finding out about the failure is where a platform has a choice. Beyond waiting for Anthropic's email, a platform on Claude Platform can subscribe to two kinds of events: encryption key events for keys, and customer-owned storage events for buckets.